After-hours coverage of flagged student messages can be handled in more than one way. Human review is offered by additional platforms or companies that some schools and districts bring in for monitoring outside class hours. A district can also stop student interaction after classes by pausing the interactive student chat rooms. Senior Product Manager Keanon O'Keefe described both approaches for districts that use MagicSchool, the K-12 AI platform.